**What is the MCP Tasks and Events group actually working on right now?**

The charter of the Model Context Protocol (MCP) Tasks and Events Working Group names three active work items. The first is stabilizing Tasks, MCP's foundation for durable asynchronous execution, and promoting it into the core protocol. The second is SEP-3415, the Events Extension. The third is a reference implementation in Tier-1 SDKs. All three serve the group's two-part mission: continuing the development of Tasks and defining how servers proactively notify clients of state changes.